A clinical study protocol has to say how the intervention is administered, prepared and handled, how doses are modified (if applicable), how randomization and blinding work, how compliance is monitored and how treatment is discontinued. In Anthropic's anthropics/healthcare repository on GitHub, the clinical-trial-protocol skill for Claude Code places this material in Sections 6 and 7. The subskill that writes those two intervention-specific sections is Step 3, "Clinical Protocol Intervention Details".